A Claude API response that describes a member of a Workspace always labels itself with the fixed string `"workspace_member"`. The response to Create Workspace Member (`POST /v1/organizations/workspaces/{workspace_id}/members`) shows the label next to the user, Workspace and role:

```json
{"type": "workspace_member", "user_id": "user_01WxYzAbCdEfGhJkMnPqRsTu", "workspace_id": "wrkspc_01AbCdEfGhJkLmNpQrStUvWx", "workspace_role": "workspace_admin"}
```

The label is held in `type`, the object type field of `WorkspaceMember`.